**Designer here, first time prompting a model for frontend code. Will Claude Sonnet 5 respect exact values like pixel radii and hex colors, or treat them as suggestions?**

Claude Sonnet 5 follows explicit specs precisely, and supplying a concrete alternative is a reliable way to move it off its default visual style. Your spec can cover visual direction, layout, corner radius, typography, the order of sections, button hover behavior, and an exact palette. A few lines from such a brief:

```text
Use 4px corner radius consistently across cards, buttons, inputs, and media frames.

Color palette should stay within this range:
#E9ECEC, #C9D2D4, #8C9A9E, #44545B, #11171B.
```

Hover motion can be just as specific, for example `transition: all 160ms ease out`. Vague requests such as "make it clean and minimal" tend only to swap one fixed palette for another.